Which details of your telemetry and encryption setup get written down when the Anthropic Terraform provider, currently in beta, manages them? Endpoint URLs and header names are recorded for OpenTelemetry destinations, and identifiers are recorded for encryption keys. Secrets aren't part of what is kept for these organization resources. The place where those URLs, header names and identifiers are stored, in plain text, is Terraform state.